**Questions about overlapping intervals in a hillclimb eval report (state schema v2)**

*My baseline and `v2` have overlapping confidence intervals, yet the comparison is marked significant. Is that a bug?*

Not necessarily. The two intervals you are comparing are `SplitScore` CIs, each describing one variant by itself. The comparison against the baseline is a different object, a `PairedDelta`, stored in `state.json`, the file that an adapter produces and the `report.html` renderer consumes. Unpaired intervals can overlap while the paired delta is clearly non-zero.

*How does the paired calculation differ?*

It works case by case. For every case that both variants ran, it averages the variant's reps (repeated runs of that case), averages the reference's reps, and subtracts the second average from the first. The confidence interval is then taken over that list of per-case differences.

*Why does that detect smaller changes?*

Between-case variance cancels. Some eval cases are hard and others easy, and that spread enters each unpaired interval. Subtracting within a case removes it, which makes the paired comparison the more powerful one.

*What do the five fields mean?*

```ts
{
  mean:  number,
  ci_lo: number, ci_hi: number,
  n:     number,
  significant: boolean,
}
```

`mean` averages `variant_mean - ref_mean` over the cases. `ci_lo` and `ci_hi` are the bounds of a Wald CI over those per-case deltas. `n` counts cases present in both variants. `significant` is true when the interval excludes zero.

*Is `n` the number of reps?*

No. Reps are averaged within each case first, so 40 shared cases run three times each give `n` = 40, not 120.